A team building a meeting-notes summarizer on Microsoft Foundry has set up all its existing deployments on the Azure-run option. A developer tries to plan the same setup for Claude Opus 5.6 and cannot find that choice.

Foundry has two hosting options for Claude, Hosted on Anthropic and Hosted on Azure, and availability differs by model. Claude Opus 5.6 is available only as Hosted on Anthropic. Claude Sonnet 5.6 is available with both options.

The team can run Claude Opus 5.6 as Hosted on Anthropic, or choose Claude Sonnet 5.6 to stay with Hosted on Azure. The hosting option also affects some tools: Hosted on Azure offers only the basic `web_search_20250305` web search tool and the basic `web_fetch_20250910` web fetch tool.